Priya writes internal tools in C# on a Linux laptop. Her team runs a small program that exposes warehouse lookups as tools, and she wants a terminal chatbot that can use it. She wonders whether she needs Windows or a different language.

She needs neither. What she wants is an MCP client: a program that connects to Model Context Protocol (MCP) servers and lets a language model use the tools they offer. The C# MCP client tutorial builds one as a .NET console chatbot powered by Claude.

Three requirements apply before she starts:

- .NET 10.0 or higher
- An Anthropic API key, obtained from the Claude Console
- Windows, Linux, or macOS

Her Linux laptop qualifies, so she checks that her .NET version is at least 10.0 and gets a key. The finished code is the `QuickstartClient` sample in the `modelcontextprotocol/csharp-sdk` repository on GitHub.